Inference hooks enforcement (Claude Enterprise only) lengthens every governed request in the organization by the round trip to your AI security server, the service that returns allow or deny. Turning on **Validate tool calls** makes any response that produces a tool call frame wait for its verdict as well, and turning on file checks makes each checked upload wait. Both of those waits occur in shadow mode too. Make verdicts fast, and load-test the server ahead of a rollout to a large organization.